Screenshot reproduction for the 2,000+ tutorial images of Skyline, the MacCoss Lab's protein analysis software, became fully automated and nearly 100% reproducible. The lab extended the system with Claude Code, adding diff-only views and pixel change amplification. Claude also wrote an MCP server in C#, an integration that gives it access to this data, so that it can "see" the diffs.